A task budget is an advisory number of tokens given to Claude for a full agentic loop, covering thinking, tool calls, tool results, and output. On Claude Opus 4.7, the model sees a running countdown and uses it to prioritize work and finish gracefully as the budget is consumed. Anthropic launched task budgets in beta on that model on April 16, 2026, with requests needing the `task-budgets-2026-03-13` beta header.